**Do channel-level instructions in Claude Tag replace the workspace's instructions? I figured the most specific one wins.**

They don't replace them. Claude Tag joins the `instructions` text of every level: the channel, its workspace, and your Slack defaults (the organization-wide values set in claude.ai). For that reason, a channel read with `include_inherited` set to `true` gives `instructions` a list in `sources`, where a setting such as `reply_mode` has one object:

```json
"instructions": [{ "type": "slack_default" }],
"reply_mode": { "type": "default" }
```

In this example only the Slack defaults set instructions, and the source is still a list. The Claude Tag API is in beta for Claude Enterprise organizations only.